The compliance-scan and compliance-lookup helpers are both included in Claude for Financial Advisors, a Claude Cowork plugin for financial professionals. The first, compliance-scan, scans one piece of client-facing content against the Marketing Rule's seven general prohibitions and the specific content rules, such as those on performance, testimonials, third-party ratings and promissory language. The second, compliance-lookup, checks one thing against one connected system on behalf of the plugin's compliance skill, for instance who a testimonial's author is to the firm: client status, relationships, conflicts.